**Q: How do I block a tool call from my permission callback in the Python Agent SDK? Can I just return False?**

Return a `PermissionResultDeny` object rather than a boolean. A `can_use_tool` callback, which replaces the interactive permission prompt in the Claude Agent SDK for Python, returns either `PermissionResultAllow` or `PermissionResultDeny`. The deny dataclass has three fields. `behavior` must be `"deny"` and already defaults to it. `message` is a `str` explaining why the tool was denied, defaulting to `""`. `interrupt` is a `bool` for whether to interrupt the current execution, defaulting to `False`.

```python
async def can_use_tool(tool_name, input_data, context):
    if tool_name == "Bash":
        return PermissionResultDeny(message="Shell commands are off for this task")
    return PermissionResultAllow()
```

The SDK calls the callback only when permission evaluation resolves to a prompt, so calls already approved by `allowed_tools`, a settings allow rule or the permission mode skip it.